The NOL (net operating loss) carryforward schedule in the 3-statement-model skill's formula reference, from Anthropic's anthropics/financial-services repository, tracks losses generated and used. EBT is pre-tax income. For a new business or the first modeled period, the beginning balance is 0, and the balance can rise only through realized losses, never through an assumption.

```
Beginning NOL Balance (Year 1 / Formation = 0)
+ NOL Generated (if EBT < 0, then ABS(EBT), else 0)
- NOL Utilized (limited by taxable income and utilization cap)
= Ending NOL Balance
```